Rafael contested the directory's decision on version 2 of his real-estate listing plugin. While waiting for an answer, he spots a typo and is about to merge a quick correction to the branch the directory follows.

His case is a refused version. In Anthropic's directory, a refusal stops one version of a plugin, and an appeal of it covers that version. If Anthropic agrees with the appeal, that version is published. A new commit, however, replaces the version, and the appeal no longer applies.

Rafael therefore has a choice. He can hold the typo fix off the tracked branch until the appeal is decided, watching for replies on the appeal's case page in the developer portal at claude.ai/directory/manage. Or he can merge it, and the directory checks the new commit in place of the appealed version.